The tres-invoice-bill-matching skill, in the TRES Finance plugin for Claude Code, does not insist on an exact ID when a user refers to an invoice or bill. It accepts loose forms such as "INV-123", "Bill 9988" or "the bill for Acme last week". Such references are handled by the `freeText` filter on two TRES queries, `erpInvoices` and `erpBills`.